Luis maintains an open-source library, and he wants every working session with Claude to end with a reminder about tests, the build and the docs.

The hookify plugin from Anthropic's claude-plugins-official repository has an event for this. Rules with `event: stop` match when the agent wants to stop, which makes them completion checks. The plugin's writing-hookify-rules skill recommends them for reminders about required steps, completion checklists and process enforcement. Its example uses `.*`, a regex for any characters repeated zero or more times:

```markdown
---
event: stop
pattern: .*
---

Before stopping, verify:
- [ ] Tests were run
- [ ] Build succeeded
- [ ] Documentation updated
```

Luis adds the required `name` and `enabled: true` lines and saves the rule in the `.claude` directory, for instance as `hookify.require-tests.local.md`.